`npi_search_providers` searches providers by name, location, specialty or organization. It belongs to the NPI MCP connector, where an NPI is a provider's 10-digit number. The Healthcare MCP Tool Reference in Anthropic's Prior Authorization Review Skill notes that the tool supports wildcards and can filter by individual (NPI-1) or organization (NPI-2).